The C# `using` statement is the preferred way to dispose of a C++/CLI wrapper in the Zoom plugin's Windows Video SDK guide, and it calls `Dispose()` automatically when the block ends. The guide also shows an alternative: an explicit `Dispose()` call inside a `finally` block, which runs the C++/CLI destructor `~ManagedWrapper()`.

```csharp
using (var wrapper = new ManagedWrapper()) {
    wrapper.Initialize();
    // use wrapper...
}  // Dispose() called automatically
```